An IT administrator at a logistics company set up her firm's Claude Enterprise organization a while ago and never touched the option that lets Claude look things up online. She wants to know whether it will stay off if she does nothing.

It won't, unless her organization is in an exempt group. On December 16, 2026, Anthropic announced in the Claude changelog that web search would turn on by default on January 15, 2027 for existing Enterprise organizations that haven't saved a setting for it. Web search lets Claude search the web and read linked pages. The exempt groups are organizations with HIPAA or CMEK and those on K-12 programs.

She never saved a setting, so the change covers her organization. If she wants it kept off, she selects Keep disabled in Organization settings > Capabilities before January 15, 2027.